Fatima unshared a draft budget planner she made with Claude, yet a colleague mentioned reading it that afternoon. The company's administrator pulls the record from the Compliance API feed (GET `/v1/compliance/activities`) and sees this in the `claude_artifact_sharing_updated` activity:

```json
{"audience": []}
```

An empty `audience` has a narrow meaning: the artifact itself is not shared with named users, its organization or anyone with the link. It does not prove that nobody else can open it. People can still have access in other ways, such as through a folder the artifact is in or a folder above that one.

The administrator's next step is to check folder history. Changes people make to a folder's sharing appear as `role_assignment_granted` and `role_assignment_revoked` on the folder, and moves appear as `claude_artifact_moved` and `claude_artifact_folder_moved`.